Request logs that capture only headers can still be matched to parsed Claude Managed Agents webhook events, because the event's identifier travels in both the headers and the body. In the body it is the top-level `id` field, read as `event.id` in the Python SDK after `client.beta.webhooks.unwrap()` verifies and parses the delivery. Among the headers, the identical value appears under the name `webhook-id`.